The HIPAA-ready configuration changes how an organization moves work from standalone Claude Design (claude.ai/design, closing December 14, 2026) into Claude. Projects can move once an owner turns on Artifacts and Design, and each one arrives private to its owner. Design systems need two more steps: an owner turns on the Design systems setting and then uses "Move everything." Moved projects, moved design systems, and standalone Claude Design itself aren't covered under the organization's business associate agreement (BAA), so protected health information (PHI) must be kept out of them.